Claude Code comes with bundled skills and workflows, such as `deep-research`. Administrators of third-party (3P) Claude Desktop deployments who did not want them available on a given device got a way to switch them off in v1.15962.0, dated 2026-06-25. They did it through managed config for that device, using the key `disableBundledSkills`.